The account gap analysis in `tres-erp-rule-suggestions`, a skill of the TRES Finance plugin for Claude Code, checks the chart of accounts for what ERP rules will need, and it gives Claude two specific instructions. Where the only inventory account is a generic "Inventory Asset", Claude recommends creating per-asset or per-wallet accounts for the significant assets or wallets. On gains and losses, the skill notes that some organizations prefer a single combined Realized Gain/Loss account, so Claude asks which arrangement the user wants.